**We route cheap tasks to Haiku and harder ones to Sonnet. Will context editing work for both, or do we need a fallback path?**

Both are covered. Context editing, which clears old tool results or thinking blocks from a growing conversation, is available on all supported Claude models. The list includes Haiku models (`claude-haiku-5-5`, `claude-haiku-4-5-20251001`) and Sonnet models (`claude-sonnet-5-6`, `claude-sonnet-5-5`, `claude-sonnet-5`, `claude-sonnet-4-6`), along with Opus, Fable and Mythos models. The feature is in beta, so requests need the header `context-management-2025-06-27`. One thing does vary across your routes: without the `clear_thinking_20251015` strategy, each model class has its own default for keeping earlier thinking. Code that spans classes should include that strategy and set `keep` explicitly.